Developers who want to manage the whole lifecycle of an API from inside Claude Code can look to a plugin that runs on the Postman MCP Server. That plugin is named Postman, and it appears in the Claude plugin marketplace. Full API lifecycle management is how the marketplace entry sums up its purpose, and the entry states that the Postman MCP Server powers it.